# Close reading: the trace-context injection call for raw HTTP requests to the Claude API (C#)

C# code that reaches the Claude API over raw HTTP, or through a client other than the Anthropic SDK, connects API spans to its own OpenTelemetry traces with one statement. Trace context is the information that identifies the active span, and this statement writes it into the outgoing request's headers.

```csharp
using System.Diagnostics;
using OpenTelemetry;
using OpenTelemetry.Context.Propagation;

new TraceContextPropagator().Inject(
    new PropagationContext(Activity.Current?.Context ?? default, Baggage.Current),
    request,
    (carrier, key, value) => carrier.Headers.Add(key, value));
```

**The receiver.** `TraceContextPropagator` performs the injection. It lives in `OpenTelemetry.Context.Propagation`, alongside `PropagationContext`.

**Argument one: what to send.** `PropagationContext` pairs two values. `Activity.Current?.Context ?? default` takes the context of the current `Activity`, and falls back to `default` if none is current. `Baggage.Current` is the second value. `Activity` is a `System.Diagnostics` type, as is `ActivitySource`, which applications use to start their spans.

**Argument two: the carrier.** `request` is the outgoing request object that will receive the headers.

**Argument three: how to write.** The lambda takes the carrier, a key and a value, and adds that pair to the carrier's `Headers`.

This statement is one of two linking methods. The other belongs to code that uses the Anthropic C# SDK: there, the application makes the SDK call from inside one of its own spans, so that its span contains the SDK span, which contains the API span.